**Every memory change leaves a record**

Nothing extra has to be requested to track edits in a Claude Managed Agents memory store (beta, persistent across sessions), because any mutation to a memory generates an immutable record. Those records answer who made a change and at what time, and they let a developer look at an earlier snapshot or bring it back. When sensitive content needs to come out of the history, the redact operation scrubs it. Each record is called a memory version, its ID has the form `memver_...`, and the version endpoints give access to it.